An admin who wants Claude to do GitHub work on a schedule, and not only when someone asks for it in a thread, needs no second GitHub configuration. Once GitHub is connected for interactive Claude Tag work, that same connection serves scheduled jobs too, with nothing extra to set up. Claude Tag's name for these scheduled jobs is routines.